A user can click an outdated in-chat widget and send a message into the conversation through `app.sendMessage` even though a newer copy has already rendered. This is possible because each call to an MCP app tool mounts a fresh iframe while earlier iframes stay mounted. The remedy recommended by the `build-mcp-app` skill in Anthropic's `mcp-server-dev` plugin is to have instances detect newer ones over a `BroadcastChannel` and render the older instances inert. The skill calls this problem supersession.